The per-traffic-class report closes the three-arm protocol, the A/B/C experiment that checks a Claude API preserved-thinking migration against a project's eval. Preserved thinking, on models such as Claude Fable 5.2 and Claude Haiku 5.5, invalidates `thinking` blocks that follow an edit to earlier conversation content. For each class of traffic, the report lines up three kinds of figures: the eval score of each of the three arms, the token usage, and the two drop counts from the runs that had `drop_block` set, one before the fixes and one after them.